**Q: How can I tell how many web searches Claude ran during a streamed response?**

Read the `usage` object on the `message_delta` event near the end of the Claude Messages API stream. The count is at `usage.server_tool_use.web_search_requests`. This event comes from a `claude-opus-5-6` stream that used one search:

```sse
event: message_delta
data: {"type":"message_delta","delta":{"stop_reason":"end_turn","stop_sequence":null},"usage":{"input_tokens":10682,"cache_creation_input_tokens":0,"cache_read_input_tokens":0,"output_tokens":510,"server_tool_use":{"web_search_requests":1}}}
```

The same object reports four token counts: `input_tokens`, `cache_creation_input_tokens`, `cache_read_input_tokens` and `output_tokens`. The request behind this event set `max_uses` to 5 in the web search tool definition, while the reported number of search requests was 1. The `usage` object in that stream's opening `message_start` event has no `server_tool_use` field, so look for the count in `message_delta`.